The weekly reliability report for a solar installer's proposal generator shows an alarming failure rate, although customers receive their proposals without trouble. The report counts every ended agent thread as a failure.

That count misreads `session.thread_status_terminated` in Claude Managed Agents (beta, header `managed-agents-2026-04-01`). The event means a thread terminated and accepts no further input. An unrecoverable error is one possible cause, but there are ordinary ones too:

- The thread was archived.
- It was an advisor thread, which terminates when its consultation ends.
- It belonged to a workflow run, whose threads the server archives itself.

A proposal that involved an advisor consultation or a workflow run can therefore log terminations with nothing wrong. The report shouldn't equate this event with failure. Whatever the cause, the application should stop directing input at that thread.